**`agent-memory-2026-07-22` and Managed Agents Memory in the Python SDK**

`agent-memory-2026-07-22` is a beta header that the Anthropic Python SDK added in version 0.116.0, released on 2026-07-02. Memory for Claude Managed Agents (CMA) had appeared in the SDK before that: version 0.97.0, released on 2026-04-23, added the CMA Memory public beta.